A client reading Verification Portal link and unlink events from the Compliance API (`GET /v1/compliance/activities`) needs to know what kind of account each event concerns. The event labels it as `"aws_account"`, `"google_cloud_project"`, `"user_profile"` or `"unspecified"`, and further labels may appear over time, so the client should expect values beyond these four. That label sits in `account_type`, present on both `verification_portal_account_linked` and `verification_portal_account_unlinked` activities.